A pub-quiz generator has Claude check facts on the web through the Claude API. Its chat framework assumes that every request ends with something from the user, so when a response comes back unfinished, it adds a filler line and resubmits. The request is rejected with `was found without a corresponding ... block`.

The unfinished response had `stop_reason` `pause_turn`, and it held a `server_tool_use` block with no result block, meaning a server tool was still waiting to run. The added user message keeps that tool from running.

Delete the filler line. The next request's last message must be the paused response itself, sent as an `assistant` message. One other case takes priority: if the error ends with ``but no `<name>` tool was provided`` or `is not available after the last message`, restore the same `tools` array instead.